**Q:** We added "just answer directly" to speed up Claude Sonnet 5.6, and now our multistep shipping cost estimates have errors. Coincidence?

**A:** Probably not. On Claude Sonnet 5.6 (`claude-sonnet-5-6`), asking for a direct answer can cause mistakes in multistep calculations, and a shipping estimate built from several steps fits that description. Remove the instruction.

You can still reduce how much this model thinks under adaptive thinking, the mode where Claude decides for each request whether and how long to reason. Start the conversation with the system prompt text from the Claude Sonnet 5.6 prompting guide, which is the recommended way to cut that model's thinking. Then run the same estimates with and without the change and compare answer quality before shipping.